**My platform isn't one where server-side refusal fallback is documented. How do I wire up the handler version in C#, and how does it tell conversations apart?**

The Anthropic C# SDK's beta `BetaRefusalFallbackHandler`, in namespace `Anthropic.Helpers`, is configured on the client through `Handlers` and lists the models to fall back to after a refusal. Per-conversation state is a separate object: create it with `BetaFallbackState.Create()` and scope it around the conversation's requests with `Use()`.

```csharp
using Anthropic;
using Anthropic.Helpers;

var client = new AnthropicClient {
    Handlers = [new BetaRefusalFallbackHandler { Fallbacks = [new("claude-opus-4-8")] }]
};

var fallbackState = BetaFallbackState.Create();
using (fallbackState.Use())
{
    // send this conversation's requests here
}
```

The example uses `AnthropicClient`, so set `Handlers` on your own platform's client in the same way. A `claude-sonnet-5-5` request that sends `between_tools` can't use this handler.